**Exit condition of the empty-patch loop**

The empty-patch loop in the self-hosted Claude Managed Agents move on GKE runs this command against every Agent Sandbox object in the cluster to store it as `v1beta1`:

```bash
kubectl -n "$namespace" patch "$type" "$name" --type=merge -p '{}'
```

It's finished when all of its output lines end in `patched (no change)`. Short of that, fix whatever caused a patch to be refused and run the loop again. Leave `storedVersions` on the custom resource definitions alone in the meantime, because Kubernetes won't check that the loop completed.